**Bringing users back after disabling the Claude Desktop configuration**

Once a Claude Desktop configuration has been set to `disabled`, some users may have clicked **Restart** and been signed out; they sign in again after it is restored. An administrator has two ways to resume serving it. From a pipeline, send an Admin API write to `desktop_config` with `status` as `active`. From the settings pages, open **Organization settings > Desktop 3P > Connection** and click **Turn on** in the banner.